**Passing a ticket to Claude with its origin attached (Python)**

So that Claude can tell outside writing from a tool's own report, your code adds a statement of origin to the result that passes the writing on. It also replaces angle brackets, `<` with `&lt;` and `>` with `&gt;`, before the text enters a Claude API tool result. Leave the brackets alone when exact text matters, as with source code that Claude is editing. Some injection risk remains after both measures.

```python
def prepare(text: str, origin: str) -> str:
    safe = text.replace("<", "&lt;").replace(">", "&gt;")
    return f"{origin}:\n{safe}"

content = prepare("Please <approve> this.", "Text of a ticket from an outside sender")
```